Much of a purchasing clerk's week at a furniture wholesaler is spent on supplier websites. He fills in web forms, copies figures off pages and repeats the same sequence of steps many times over. He asks whether an assistant could help in the place where this work happens.

Claude in Chrome is Anthropic's answer: it brings Claude into the browser. In its November 20, 2025 article on the Claude apps, Anthropic listed three things it is for: handling forms, extracting data and automating repetitive steps. The article presented this as part of Claude meeting people where they are working. The clerk's chores line up with that list, so he can use Claude in Chrome for the supplier forms, for pulling the figures from pages, and for the steps he keeps repeating.